Lena leads a platform team and is writing a guideline for dozens of scripts that call Claude Code unattended. She wants one default to recommend, and she wants it to hold up after future upgrades.

For Claude Code, the recommended mode for scripted and SDK calls that don't need hooks is `--bare`. This flag skips auto-discovery of hooks, skills, custom commands, subagents, MCP servers, auto memory and CLAUDE.md, which shortens startup. It will also become the default for `-p`, the non-interactive flag, in a future release.

Her guideline therefore says to write calls such as `claude --bare -p "Summarize README.md" --allowedTools "Read"`. It adds one exception: hooks don't run in bare mode, so any script that depends on hooks must not use it.